**Q: Native Windows, partial clone of the repo, session on Claude Opus 5. Good to go for an `/eval-builder` code review eval?**

Not yet, because all three need attention. Claude Code's `/eval-builder` (public beta) requires a full clone of a Git repository, and that repository's history must include bug fixes or reverts.

Code review evals, which run `/code-review` on your past pull requests, add two more conditions. The session model that runs and scores the reviews has to be something other than Claude Opus 5, for example Claude Opus 5.5. On native Windows, you also need Git Bash.

The general requirements still apply: a Claude subscription, Claude Code v2.1.346 or later, and telemetry left on.